**Q: My repo has a website, some tests, and a Claude plugin tucked away in `tools/acme-notes`. Do I have to move the plugin to the top level before I submit it to the Claude plugin directory?**

No. The directory defines the plugin folder as whichever folder contains `.claude-plugin/plugin.json`, the plugin's manifest, and that folder can be the repository root or a subfolder. Your layout works if it looks like this:

```
tools/acme-notes/
  .claude-plugin/
    plugin.json
```

Submit `tools/acme-notes` itself. If you point the developer portal on claude.ai at a folder that has no `.claude-plugin/plugin.json`, selecting **Validate** produces the blocking finding **No plugin.json**, and you can't submit until you fix the problem and validate again.